**Q: We have eval scripts and an authenticated `gh` CLI on our own machine. Can a Claude Managed Agents agent trigger those, or are host-side custom tools only good for HTTP APIs?**

It can trigger them. The host-side custom tool pattern isn't limited to third-party APIs such as a Linear GraphQL call. The same shape works for the `gh` CLI, for local eval scripts, and for anything else that needs host-side auth or binaries.

Declare a tool with `type: 'custom'` on the agent. Your orchestrator, the process reading the session's SSE stream, watches for an `agent.custom_tool_use` event whose `evaluated_permission` is `'allow'`, runs the command or script on your machine, and sends the output back as `user.custom_tool_result`. Only the work done in the handler changes, and the container never sees the credentials.